**`#141413` has two jobs**

The hex value `#141413` shows up once as text and once as a background. As text, it sits on `#FFFFFF`, which becomes `#F5F4ED` on hover. As a background, it carries `#FAF9F5` words and turns `#262624` on hover. The first combination is the light Claude button and the second is the dark Claude button. Both are used for sign-in and Linked billing in Claude Platform OAuth, which is in beta, and their colors are not open to change.